A security tester on Linux wonders whether a misbehaving tool could get at a hidden file by dropping a shortcut to it in a spot the tool is permitted to read.

Anthropic Sandbox Runtime (srt) closes that route. On Linux its read-side entries are matched by the name they are, not by what they point at. An `allowRead` entry re-allows the name it names, so a link planted at an allowed path cannot re-open a denied one. The same rule governs single files: a `denyRead` entry naming a file is lifted only by an `allowRead` entry naming that same file. If the tester lists a symlink to the file in `allowRead`, that entry names the link, and the deny on its target stays in force.